**Q: We sit behind a corporate proxy, and I suspect it's why Claude Code isn't showing HIPAA in `/status`. Account and org look right. How do I prove it's the network?**

Claude Code learns that your Claude Enterprise organization's HIPAA configuration is on by fetching an organization policy from `api.anthropic.com`, and that fetch can be blocked. Enter `/status` and look for an `Organization policy` line, which gives the cause.

Outside a session, run this and read the same line:

```bash
claude doctor
```

It says where Claude Code loaded the policy from, or why the policy didn't load. To fix a blocked fetch, allow `api.anthropic.com` through your proxy, then restart Claude Code. Allow the whole host over HTTPS on port 443, not individual paths.